**Q: Beyond reacting to throttling, does Anthropic's Enterprise Search plugin say anything about avoiding rate limits in the first place?**

Its source-management skill gives four pieces of prevention advice. First, avoid unnecessary API calls by checking whether a source is likely to have relevant results before querying it. Second, use targeted queries over broad scans when possible. Third, for digests, batch requests where the API supports it. Fourth, avoid immediately re-running a query if the same search was just run, a practice the skill labels "Cache awareness". The batching advice is conditional, since it depends on the API supporting batched requests.